Kenji, an administrator at a hotel group, is setting up Centralized Management for Claude. His proxy already admits the group's Claude organizations by ID, and he assumes that list is finished and needs no change for the new arrangement.

One more entry is needed. The proxy list belongs to Tenant Restrictions, the network-level access control for Enterprise plans and Console organizations, in which the `anthropic-allowed-org-ids` header names the allowed organization UUIDs. An organization that uses Centralized Management, or is in the middle of setting it up, also adds its parent organization ID to that header. Kenji can find the parent ID in Claude under Organization settings > Organization and access, or in Console under Settings > Organization. He appends it to the existing value after a comma, with no space between the UUIDs.